`peer-video-state-change` is the Zoom Video SDK for Web client event used to track remote video. Its payload carries `action` and `userId`. The Zoom plugin's video-rendering guide attaches and appends the video when `action` is `'Start'`, and detaches it and empties the user's container when `action` is `'Stop'`.

```javascript
client.on('peer-video-state-change', async (payload) => {
  const { action, userId } = payload;

  if (action === 'Start') {
    const element = await stream.attachVideo(userId, VideoQuality.Video_360P);
    const container = document.getElementById(`video-${userId}`);
    if (container) {
      container.appendChild(element);
    }
  } else if (action === 'Stop') {
    await stream.detachVideo(userId);
    const container = document.getElementById(`video-${userId}`);
    if (container) {
      container.innerHTML = '';
    }
  }
});
```